**Q: New to Claude Code cloud sessions here. The follow-up command asks for a "session ID". Where do I find it, and can I just paste the browser link?**

Pasting the link works. In `claude -p "your message" --cloud <session-id>`, the `<session-id>` placeholder accepts either form:

* The bare ID, which looks like `session_...` or `cse_...`.
* The session's `claude.ai/code/<id>` URL, with or without the scheme or the query string.

To copy the bare ID, go to claude.ai/code, hover over the session in the sidebar, open its **⋯** menu, and select **Copy > Session ID**. Both of these target the same session:

```bash
claude -p "Run the tests again" --cloud session_01HJKLMNOPQRSTUVWXYZ
claude -p "Run the tests again" --cloud claude.ai/code/session_01HJKLMNOPQRSTUVWXYZ
```